To shave seconds off startup, a genealogy app's launcher starts the agent's worker and begins downloading a family's scanned records at the same moment. Large archives lose the race, and the agent reports that the folder is empty or half filled.

Order matters here. In a Claude Managed Agents (beta) self-hosted sandbox, which is a container on the developer's own infrastructure, session-specific files must be staged into the working directory before any tool runs. Anthropic doesn't mount files there, so the agent's tools see only what the developer has already put in place.

The fix belongs in the spawn script or `--on-work` handler. It retrieves the session with `GET /v1/sessions/{session_id}`, reads the archive's S3 path from `metadata`, and finishes placing the records in the working directory before the worker starts running tools.